**Q: Which Claude integration gives me an inventory of our AI use and spots agents going rogue?**

Capsule Security offers both. It connects to the Claude Compliance API, which lets outside security platforms monitor Claude activity, and turns your organization's members, conversations, and activity into an auditable AI inventory. From that inventory, security and compliance teams get continuous visibility, data-leakage detection, rogue-agent detection, and audit-ready governance over Claude usage. Keep in mind which data each product exposes. The Compliance API provides conversation content, including chats, uploaded files, and projects, for Claude Enterprise. For Claude Platform it provides activity feed events, and prompts and model responses are not available. Capsule Security has a setup guide for the integration.